A host name, a category, the time, and whether the check came from a signed-in user: Anthropic records these four items about a site checked by Claude in Chrome or by the built-in browser of Claude Desktop on third-party (3P). The record leaves out the account ID, the organization ID, and the IP address. What triggers it is a match, meaning that the checked site appears on Anthropic's site safety list, and the category is the one the site has on that list.